**Response shape of List Service Accounts**

The List Service Accounts endpoint (`GET /v1/organizations/service_accounts`) in the Claude API's beta organization API returns an object with two fields. `data` is an array of `BetaServiceAccount` objects, each describing a service account. `next_page` is a string or null: an opaque cursor for the next page, or null if there are no more results. A shortened example, with most account fields omitted:

```json
{
  "data": [
    {
      "id": "svac_01SDCCSbTxrXDpWc1phhtcfK",
      "name": "ci-deploy-bot"
    }
  ],
  "next_page": "next_page"
}
```